To rerun an access check that didn't pass, open the cloud account from the **Linked accounts** page in the Verification Portal for Claude Platform and click **Retry verification**. No link exists at this point, so don't treat the AWS account, Google Cloud project or Azure subscription as linked. This is the response to an account whose status reads **Verification failed**.